**Worked example: a slow, cache-breaking travel agent**

Suppose a team builds a travel agent on Claude that renders trips through a `present_itinerary` tool. Users stare at a spinner, and requests rarely read from the prompt cache. The system prompt opens with the current time and the page the user is viewing. Anthropic's "A guide to the anatomy of effective commerce agents" (September 2, 2026) addresses both symptoms.

**Diagnosing the cache.** Prompt caching works on prefixes. A request reads from cache only up to the first byte that differs from an earlier request. A timestamp or current page at the top of the system prompt therefore breaks the cache on every request, with no visible error, and the guide's authors call this the most common mistake they see.

**Reordering.** The team sorts the request by how often each part changes. Most of the system prompt and the tool definitions form the global segment, which comes first, stays byte-identical across turns and sessions, and ends in a cache breakpoint. The traveler's per-user context and conversation history form the session segment, which comes second. The time and page are volatile, so they move to the very end. They can sit in a tagged block in the newest user turn. If the model supports mid-conversation system messages, they can instead be a system-role message appended to the messages array.

**Removing the spinner.** By the guide's figures, a rendered commerce response usually runs 500–700 output tokens, which means five or more seconds of waiting when nothing streams. The team forwards each parameter of `present_itinerary` to the client as it streams, and the itinerary fills in progressively. This shortens perceived latency, the time until the screen does something, and the model itself is unchanged.